A museum archivist has thousands of scanned photographs and has been paying volunteers to type out a description of each one before any software can work with the collection. She wonders whether an AI model could look at the pictures directly.

Claude's vision capabilities, available to developers using Claude on Google Cloud's Vertex AI, cover this need. A developer includes images in the messages sent to Claude and asks a question about them. Claude can describe what an image contains, compare several images, count objects, or perform complex visual analysis. For the archive, a developer could send one scan and ask for a description, or send two scans and ask how they differ. Simple prompts often give poor results even with clear images, so the request should spell out detailed guidelines and analysis steps.